**My understanding is that the cookbooks review-issue command doesn't ask every bug reporter for a pull request, only when the fix is simple. Correct?**

Correct. For bug reports, `.claude/commands/review-issue.md` in anthropics/claude-cookbooks has Claude acknowledge the report, thank the reporter and verify the issue if possible by checking the referenced file or code. A valid, simple bug gets an invitation to submit a PR with signed commits. A valid, complex bug gets an acknowledgment that it's on the radar. An already fixed bug gets a reference to the fixing PR or commit. The example invitation reads: "Thanks for the report! Would you be open to submitting a PR to fix this? If so, please ensure you use [signed commits](https://docs.github.com/en/authentication/managing-commit-signature-verification/signing-commits)"